Before adding anything to the team's standard setup, a platform engineer named Dele likes to write down exactly what it brings along. A colleague has asked to use Workday's agent from Claude Code, and Dele needs the parts list for his notes.

The Workday Developer Agent plugin for Claude Code includes four components. The first is a skill that tells Claude when to delegate a task to the Developer Agent, Workday's agent for developing Workday Extend apps. The second is a local MCP server, which is started through the Workday CLI, known as `wdcli`. The third is a session start hook, a check that runs when a session begins and looks at whether Claude Code was opened in an Extend project. The fourth is the `/dev-agent-doctor` command, which checks the `wdcli` install, the sign-in and the IDE extension.